**Why the returns fold went first**

Being the smallest change to watch is the reason the runbook starts with the returns fold, even though the audit's plan ranked another item higher by default. That higher item was the merge of two subagents, done as a single fold of both directly into the main agent. The pair in question is `orders` and `shipping`, as recorded in the support-desk example run of the single-agent-loop-kit repository `anthropics/single-agent-loop-kit`.